**In Messages API content blocks I write `file_id: ...` inside an object. Do the Claude Files API management methods in TypeScript want `{ file_id: ... }` as well?**

No. `retrieveMetadata`, `delete` and `download` each take the file ID string itself as a positional argument. The `file_id` key is how a content block in a message refers to a file, while these three methods receive the bare string:

```typescript
import Anthropic from "@anthropic-ai/sdk";

const client = new Anthropic();
const fileId = "file_011CNha8iCJcU1wXNR6q4V8w";

const meta = await client.files.retrieveMetadata(fileId);
const response = await client.files.download(fileId);
await client.files.delete(fileId);
```

All three live on `client.files` in Anthropic TypeScript SDK 0.119.0 or later and are called without a beta header.